# Server-to-Server OAuth and User OAuth in the Zoom Plugin's REST API Reference

The Zoom plugin for Claude, published in Anthropic's knowledge-work-plugins repository at `partner-built/zoom-plugin`, distinguishes two OAuth modes in its REST API environment variables reference. Server-to-Server (S2S) OAuth mode serves server-to-server service integrations, and User OAuth mode serves user-level integrations. Each mode calls for one variable of its own.

| | S2S OAuth mode | User OAuth mode |
| --- | --- | --- |
| Kind of integration | Server-to-server service | User-level |
| Mode-specific key | `ZOOM_ACCOUNT_ID` | `ZOOM_REDIRECT_URI` |
| Purpose of the key | Account token grant | Authorization callback URL |
| Location in Zoom Marketplace | Server-to-Server OAuth app credentials | OAuth redirect/allow list |

On the server-to-server side, the reference advises: "Use `ZOOM_ACCOUNT_ID` for server-to-server service integrations." The value supports the account token grant and comes from the credentials of the Server-to-Server OAuth app in Zoom Marketplace.

On the user side, the reference sets two requirements together: "User-level integrations require authorization code flow and `ZOOM_REDIRECT_URI`." That variable holds the callback URL for authorization, and a developer finds it in the OAuth redirect/allow list in Zoom Marketplace.

Two keys do not depend on the mode. The reference marks `ZOOM_CLIENT_ID`, which identifies the OAuth app for API access, and `ZOOM_CLIENT_SECRET`, the OAuth app secret, as required with a plain "Yes". Both are listed under Zoom Marketplace -> OAuth app -> App Credentials. A server-to-server service therefore pairs them with `ZOOM_ACCOUNT_ID`, while a user-level integration pairs them with `ZOOM_REDIRECT_URI`.